**`allow_package_managers` and `allow_mcp_servers` do not affect web tools**

In a Claude Managed Agents cloud environment with `limited` networking, the settings `allow_package_managers` and `allow_mcp_servers` add no hosts for the `web_search` and `web_fetch` tools. Turning them on does not widen what those tools can return. The way to let the tools reach a host is to add it to `allowed_hosts`, the environment's list of permitted hosts. Doing so has a second effect: the host is opened to the sandbox too.